# Briefing: replacing the reference merchant MCP server

**Subject.** In anthropics/commerce-agents, merchant-mcp-server is the part of the Managed Agents deployment that a merchant replaces. This briefing covers how it executes tools and what its README asks of a production version.

**How the reference server executes tools.** The hosted agent sees each tool under the registry's description and input schema, which is the contract that the repository's other two paths also present. Calls go through `merchant_agent.executor`. One executor exists per connection, which means one provenance record per connection as well.

**What a developer supplies.** The function `build_server` takes the merchant's own `MerchantBackend` implementation and memory store, and the result runs over streamable HTTP:

```python
from merchant_mcp_server import build_server

server = build_server(backend=MyMerchantBackend(), memory_store=MyMemoryStore())
server.run(transport="streamable-http")
```

The function can additionally be given a `memory_write_filter` and a `MerchantAgentConfig`.

**What production adds.** A production server works out the merchant and the operator from the authenticated request. From those two values it builds a `MerchantSessionContext` for each connection, and it keys the executor, the change ledger and memory by that identity. The merchant and the operator never appear as tool arguments. The server belongs behind HTTPS, and its credential is registered in a Managed Agents vault, from which the hosted agent's MCP connection draws it.